Claude Design is already available to organizations that have Claude Enterprise, according to Anthropic's page for the on-demand webinar "Getting Started with Claude Design". The page puts it in one sentence: "If you have Claude Enterprise, you already have Claude Design." Anthropic presents Claude Design there as a way to build a polished, on-brand deck, one-pager or prototype without being a designer.